A ferry operator streams Claude audit events into its security information and event management (SIEM) store. A developer there proposes a shortcut: poll the Compliance API's Security posture endpoint occasionally and use it to rebuild last month's timeline whenever events seem to be missing.

That plan fails because the endpoint keeps no history. The Activity Feed has a gap of its own, since it can deliver an activity late. As a result, each source can show a change that the other one does not.

What fits is a comparison run once a day between the attestation activities (logged sign-offs on security controls) in the SIEM and the endpoint's current results. It finds what the SIEM store lacks. Had the ferry operator only wanted to report current results, the daily check would be unnecessary.